**The Certificates section of an MCP tunnel's Console page**

The **Certificates** section sits on the tunnel detail page in the Claude Console and is where a manually generated CA gets registered for MCP tunnels on Claude Platform (research preview). Click **Add certificate**, then either pick `data/ca.crt` with **Choose file**, which takes `.pem`, `.crt` and `.cer` files, or paste the text printed by the command below. After a certificate is registered, the **Needs certificate** badge by the tunnel's name disappears.

```bash
cat data/ca.crt
```